**Two processes writing to one conversation on older Claude Code versions**

On older Claude Code releases, resuming a conversation in a terminal and then opening its stopped session's row in agent view launched a second process writing to that same conversation. The terminal wasn't recognized as having the conversation open. Just one refusal existed at the time, worded `already open in another running Claude session`, which covers a conversation held by another background session. This gap was present in versions before v2.1.248.